A store owner asks an assistant to move an order between warehouses and gets three approval screens in a row for that one action. Henrik, who built the inventory Model Context Protocol (MCP) server behind it, finds the cause: his code stops at the first missing permission and reports only that one.

The MCP authorization specification, version 2026-07-28, addresses this for HTTP-based transports. Servers SHOULD put all scopes (permissions) required for the current operation into a single challenge, meaning one `403 Forbidden` response whose `WWW-Authenticate` header lists them in `scope`. Returning one missing scope, then another on the retry, forces several authorization round-trips for one operation and degrades the user experience.

Henrik may still work out the required scopes dynamically from the request's arguments and context. Once they are determined, they should be emitted together, in the form `scope="required_scope1 required_scope2"`.